# FAQ: finding the right Compliance API activity type name

Some activity type names in the Compliance API differ from the words people use for the feature. These answers give the exact values for the `activity_types[]` filter on `GET /v1/compliance/activities`.

**Where are usage credit events?**
They start with `extra_usage_`. Enabling usage credit billing for an organization is `extra_usage_billing_enabled`, and claiming a promotional grant is `extra_usage_credit_granted`. Spend limits use `extra_usage_spend_limit_created`, `extra_usage_spend_limit_updated` and `extra_usage_spend_limit_deleted`. A request to raise a limit ends in `extra_usage_spend_limit_increase_request_approved` or `extra_usage_spend_limit_increase_request_denied`.

**What is an environment key called in the feed?**
"Environment key" is the Claude Console's name for an environment access token. Generating one is `environment_token_minted`, and revoking one is `environment_token_revoked`. The environment itself is tracked by `environment_created`, `environment_updated`, `environment_archived` and `environment_deleted`, so archiving and deleting are distinct events.

**Which types cover domain capture?**
Look for `domain_claim_`. `domain_claim_initiated` starts a claim over personal accounts on verified domains. `domain_claim_deadline_updated` means Anthropic staff or an automated process shifted a pending claim's migration deadline in either direction. `domain_claim_cancelled` means a pending claim was cancelled before taking effect, which spares those personal accounts from migration or deactivation at its deadline.

**Is "unblocked" the opposite of "allowlisted" for desktop extensions?**
No. `desktop_extension_unblocked` reverses `desktop_extension_blocklisted`, and both concern the global blocklist. An organization's allowlist has its own pair: `desktop_extension_allowlisted` and `desktop_extension_removed_from_allowlist`.